# Design Note: Sizing a Skill Around When Claude Reads It

The parts of a custom skill for Claude are read at different moments, and the size guidance for each part follows from that timing.

**The `description` does the matching.** This frontmatter field in `SKILL.md` is what Claude reads to decide whether to load the skill, so it needs to state both what the skill does and when to use it. The Agent Skills specification allows up to 1,024 characters. One sentence can be enough:

```markdown
description: Apply Acme Corp brand guidelines to presentations and documents, including official colors, fonts, and logo usage.
```

**The body is read on every load.** Whenever the skill loads, Claude reads `SKILL.md` from top to bottom, and the recommendation is to keep the file below 500 lines. Good uses of that space are step-by-step procedures, input and output examples, templates or formatting requirements, and edge cases. Formatting is the author's choice. Markdown headings, lists, and bold text are supported, and unformatted paragraphs work as well.

**Separate files are read on demand.** Detailed reference material, and anything long that matters only for some requests, should move out to files that `SKILL.md` points to. Claude opens one of them only when a step calls for it. Two benefits result: the skill stays quick to load, and more of the conversation is left for the user's task.

Applied to a brand skill, the color list and font sizes can stay in the body. A lengthy set of writing rules moves to its own file, and the body keeps a one-line pointer:

```markdown
For wording, follow `references/voice-and-tone.md`.
```